**Direct or indirect cash flow method: which does the finance plugin's financial-statements skill treat as standard?**

Indirect. In its GAAP notes on the cash flow statement (ASC 230 / IAS 7), the financial-statements skill from Anthropic's knowledge-work-plugins repository describes the indirect method as the most common. That method starts with net income and adjusts it for non-cash items. The skill says the direct method is permitted but rarely used, and it attaches a condition: a direct-method statement requires a supplemental indirect reconciliation. The cash flow reference format that the skill supplies is itself laid out by the indirect method, with "Net income (loss)" as the first line under operating activities.